**Why an agent loses settings after changing models**

An effort level, fast mode or an inference location pin can be reset when an agent on Claude Managed Agents (beta) is updated to a new model. Avoid this by retrieving the agent, noting its current settings and including the wanted ones in the update. The cause is that the old settings aren't merged into the new value. `effort`, `speed` and `inference_geo` sit next to the model ID inside one field, `model`, and a new-model update overwrites that field completely.